When a raw HTTP call to `/v1/memory_stores` in Claude Managed Agents is rejected on its beta header, the launch-your-agent skill's API reference says to swap the value for that call: replace it, never append, because two values together produce a 400. Users of the SDKs or the `ant` CLI get the swap done for them. The session call that attaches a store is unaffected and still carries `managed-agents-2026-04-01`. The replacement value, used in the docs' memory-store examples, is `anthropic-beta: agent-memory-2026-07-22`.